Reporting on consumption and spend from code involves two similarly named APIs on Claude Models on Google Cloud (Anthropic managed), and their coverage differs. Usage data can be pulled from the legacy Usage and Cost API, because its usage endpoint is the one part of it that this platform offers. An integration built on the legacy cost endpoint has no support here. The other reporting option is the beta Usage and Cost Analytics API, which the platform lists as available.